**"Start with use cases": when to build a Claude skill**

"Start with use cases" is a best practice in Anthropic's guide to creating Skills, the custom instructions that extend Claude for specific tasks. It warns against writing skills speculatively and says to build them for real, repeated tasks. The author asks two questions first: "Have I done this task at least five times? Will I do it at least ten more times?" If the answer is yes, a skill makes sense.